The `anthropic-workspace-id` header names the workspace for a Claude API request, and its value is the workspace ID. In the Anthropic Ruby SDK, set it when your API key is a personal key or a service account key scoped to the organization. API keys are one of several ways to authenticate; Workload Identity Federation is among the other options.